A multi-step analytical query reads more easily when each step is a named, commented common table expression (CTE). In one worked example, `base_users` defines the base population. Next, `user_metrics` computes per-user figures through `LEFT JOIN events e ON u.user_id = e.user_id`, with `COUNT(DISTINCT e.session_id)` and `SUM(e.revenue)`. Then `summary` aggregates by `plan_type`, leaving only `SELECT * FROM summary ORDER BY total_revenue DESC;` at the end. This three-step chain is titled "CTEs for Readability" in `sql-queries`, a skill in the data plugin of Anthropic's knowledge-work-plugins GitHub repository.